Six skills and seven commands are listed for one video plugin in the Claude marketplace. Recording, transcription, vertical video, clipping, editing and search each have a skill: `screen-recorder`, `transcribe-video`, `vertical-shorts-and-reels`, `video-clips`, `video-editor` and `video-search`. On the command side, `/setup` prepares a project, while `/clip`, `/find`, `/shorts`, `/subtitles`, `/summarize` and `/transcript` work on a video. The plugin that bundles them is VideoDB.